Nested/struct fields, written as `[struct_name].[field_1]`, trip people up, so a data-domain reference file should call them out explicitly. Queries matter in the same practical way: an actual example beats an abstract description, and it should use real table and column names so that it can be run. This guidance appears in "Tips for Creating Domain Files", beneath the domain template of the data-context-extractor skill in Anthropic's Data Analyst plugin.